"At a glance" is the first section of a science lesson plan from Anthropic's `k12-lesson-plan-creation` skill, and it holds four things. The standard appears verbatim in a `special` callout. A one-line lesson arc names the phases with their minutes. The anchoring phenomenon is given as a title or brief description, or carries a [suggested] flag. A materials list names each item plainly, for example "Data-recording cards".